For unit tests, a developer at a board-game subscription service needs a fake of the Claude security results payload. The first fixture drops empty fields and wraps everything in an invented envelope, so the tests exercise shapes that production never sends.

A Security posture response from the Claude Compliance API has five top-level fields:

- `type`: always `security_posture`.
- `organization_id`: the organization's UUID.
- `evaluated_at`: the RFC 3339 UTC time at which every control was evaluated.
- `comments_status`: whether attestation comments were read, for example `not_enabled`.
- `controls`: the array of the organization's controls, never empty.

Every field is always present, at the top level and inside each control. A field without a value is `null` and is never left out. A faithful fixture therefore has all five keys, at least one control, and explicit nulls such as `"attestation": null`.